A market-research product splits each report among several assistants: one gathers competitor data, another drafts, and a third gives a second opinion. The developer wrote a home-made dispatcher that passes text between them, and it keeps growing.

Claude Managed Agents (beta) puts delegation in the agent's own configuration. An agent is a reusable, versioned setup, and its `multiagent` field lets it hand work to other agents, either as subagents or in dynamic workflows. The same field optionally lets the agent consult an advisor model, which matches the second-opinion step.

One default matters when filling in this field. With the `multiagent_20261001` type, dynamic workflows are on unless you disable them. If the research product should not use dynamic workflows, the developer has to turn them off explicitly.